A shell wrapper at an e-bike repair network searches job output for `401` or `403` and files every match as a low-priority "fix the credentials" ticket. For one of its jobs, that rule hides a serious case.

The job is `axt-verify`, which checks the Access Transparency transparency log (beta) through Claude Platform's Compliance API. It sorts authorization errors by when they happen:

- A key that the API rejects with `401` or `403` before any checkpoint (signed summary of the log) has verified is a configuration error, exit status `2`.
- An inclusion proof, the evidence that an event is in the log, refused with `400`, `401`, or `403` for an event the Activity Feed served is a verification failure, exit status `1`.

The wrapper should branch on exit status instead of the HTTP code, and treat this `1` as a security finding.